Financial analysts who want to pose a research question in plain English and get back an instantly verifiable answer are the users of a platform that Anthropic described on April 30, 2026. Claude supplies the reasoning and interpretation in this system, while deterministic infrastructure built by the startup Kepler supplies trust and verification. The product that results from combining the two is called Kepler Finance.